**I'm in-house and new to the corporate-legal plugin. My understanding is I don't need to set up "matters" to use the integration-management skill. Correct?**

Correct, by default. The skill, from Anthropic's anthropics/claude-for-legal repository, tells Claude to check `## Matter workspaces` in the practice-level CLAUDE.md. For in-house users `Enabled` is `✗` by default, so the skill uses practice-level context and the matter machinery stays invisible.

If workspaces are enabled and no matter is active, Claude is to ask which matter the work is for. You answer by running `/corporate-legal:matter-workspace switch <slug>` or by saying `practice-level`. With a matter active, Claude is to load its `matter.md` and write outputs to that matter's folder. The skill also instructs Claude never to read another matter's files unless `Cross-matter context` is `on`.